**Q: So Claude Fable 5 got about 20% better at matching citations in Hebbia's testing?**

That mixes up two measures. On Hebbia's question-answering and citation test over financial documents, Claude Fable 5 posted about a 20% relative gain in accuracy. Citation match held roughly steady. Joe Renner, the Hebbia applied AI researcher who runs new Claude models against the company's finance benchmark, said the accuracy gain was the best he had seen from any new model. His explanation, offered as a belief, is that the improvement comes from Claude Fable 5 better understanding the evidence it finds. The figures were reported in July 2026, and the benchmark compares each new model with the one it would replace.